Doctolib's remote agents, built on Claude Code, let product managers and designers ship changes by stating clearly what they want. According to Anthropic's case study, the agent breaks the work down and adjusts the requirements to fit the codebase, best practices and guardrails. It opens the pull request, keeps it current, and folds in feedback from human reviewers and review agents. Once the change is approved, the agent merges it and runs checks to confirm the outcome.